A managing partner hesitates before letting staff connect the firm's trademark research account to Claude. She worries that a casual question could submit a filing, change a record or run up a charge.

The listing for the GleanMark plugin addresses this: "Nothing is filed, edited, deleted or paid for". The plugin does write in one limited way. Four research tools save their analysis to the user's GleanMark account so that it can be reopened:

- prosecution history analysis
- TTAB (Trademark Trial and Appeal Board) proceeding analysis
- Office Action research
- TTAB pleading research

Every other GleanMark tool only reads. The partner tells her staff what to expect. If someone has Claude analyze a prosecution history, that analysis is saved in their GleanMark account for later. If someone asks Claude to count filings or compare marks, the tool involved reads the record and saves nothing.